To flag a message or move it out of the inbox, a developer extending the email-agent demo from the anthropics/claude-agent-sdk-demos repository first searches the mail server to find it, then acts on the result. She would like to skip the search step.

That is the purpose of the `imap_uid` column, which the demo's `add-imap-uid.sql` migration adds to the `emails` table. The column stores each message's IMAP server UID, its identifier on the mail server, and this enables direct IMAP operations (star, archive, mark as read) without searching. She applies the migration to the SQLite database:

```bash
sqlite3 database/emails.db < database/migrations/add-imap-uid.sql
```

Emails synced after the migration have their UIDs populated. Emails that existed before it have `NULL` for `imap_uid`, so no UID is stored for them.